A request such as "make a 30-second ad where this person says X" or "do this for each of these 5 product photos" calls for QuickDesign's media tooling. So do multi-segment promos and explainers, upscaling 720p or 1080p video to 1080p or 4K, and image tasks: angle or state changes, white-background product shots, lifestyle composites, brand-kit-styled creatives and multi-product reference compositions. These talking-avatar, UGC, image, upscale and batch jobs are when Claude should invoke the `quickdesign` skill. Pure text generation, code edits and search fall outside it.